An internal admin panel at a bike-rental company lets staff toggle an agent's abilities with checkboxes. Its developer sees each tool's name twice in the API's replies and wonders whether the save button has to send it twice as well. It does not. In Claude Managed Agents, entries in the `configs` array of `agent_toolset_20260401` override settings for one built-in tool, and their `type` field simply holds the same value as `name`. A request may omit `type`, since the server infers it:

```json
{ "name": "bash", "enabled": false }
```

Responses always include it, so that entry is returned with `"type": "bash"` beside `"name": "bash"`. The panel's code that reads responses can rely on `type` being present, while its code that writes requests may send it or leave it out.